Just before opening a pull request to anthropic-sdk-python, a technical writer who changed one module and a code sample in the README asks which command tidies her work and which one checks it.

`./scripts/format` does the tidying. It runs `ruff format` and `ruff check --fix`, and it also formats the code blocks in `README.md` and `api.md`, so her sample is covered.

`./scripts/lint` does the checking. It runs ruff, a dependency-cap check, pyright in strict mode, mypy and an `import anthropic` smoke test.

```sh
./scripts/format
./scripts/lint
```

Since the lint script includes both pyright in strict mode and mypy, her module goes through both type checkers in that one command.